**Q: My MCP tool has a dozen parameters, and since there's no cap I figured I'd expose all of them as headers. Any reason not to?**

Yes. Under SEP-2243 (created 2026-02-04, Final), the Model Context Protocol's header design for the Streamable HTTP transport, tool authors SHOULD limit `x-mcp-header` annotations to parameters that provide clear infrastructure benefits. That annotation mirrors a `tools/call` parameter into a custom HTTP header so that load balancers, proxies, rate limiters and firewalls can act on it without parsing the body. A value like a region or tenant used for routing fits that purpose. The SEP sets no maximum count, but servers, intermediaries and clients MAY impose their own limits on header number and size. Later protocol changes appear in the current MCP specification.